An identity system that issues 45-second tokens won't work with the defaults of a self-hosted Claude Managed Agents server using the `oauth_exchange` supplier. The server rejects model gateway tokens whose validity falls short of its renewal margin, which is `90s` unless changed. Lower the margin beneath the token lifetime with `inference.credentials.renew_before`. With the value below, the server abandons a cached token 15 seconds ahead of expiry and gets a fresh one for the next model call.

```yaml
inference:
  credentials:
    supplier: oauth_exchange
    renew_before: 15s
```